# Briefing: formatting, static analysis and locked dependencies in anthropic-sdk-java

**Subject.** The anthropics/anthropic-sdk-java repository contains the Anthropic SDK for Java. This briefing covers the tooling that governs code style, code analysis and dependency versions there.

**Formatters.** Each language has its own tool. Kotlin is formatted with ktfmt, and Java is formatted with palantir-java-format.

**Static analysis.** The repository analyzes code with detekt. Its configuration has two parts: an allowlist at `config/detekt/detekt.yml`, and custom Java-interop rules that live in `anthropic-java-detekt-rules`. Findings that already existed are baselined per module, and those baselines sit under `config/detekt/`.

**Commands.** A contributor lints with the first script below and formats with the second:

```sh
$ ./scripts/lint
$ ./scripts/format
```

**Dependency locking.** A lockfile records a resolved dependency graph. Every module, plus `buildSrc`, pins its graph to a checked-in file named `gradle.lockfile`. Because locking runs in strict mode, resolving a configuration that has no matching lock state makes the build fail. The repository's CONTRIBUTING.md gives two examples of when this happens: after a dependency is added, and after a version is bumped in `gradle/libs.versions.toml`.

**Where to look.** For the analysis allowlist and the per-module baselines, open `config/detekt/`. For the custom rules, open `anthropic-java-detekt-rules`. For a module's pinned dependencies, read its `gradle.lockfile`.